Late results from an async tool can only be matched if the Claude API can still find the call they answer. A call that was in progress when threshold compaction (beta header `compact-2026-01-12`) summarized the conversation lives in the messages before the `compaction` block. Send those messages unchanged, followed by the block, and continue doing so after the tool completes. A request that omits them and includes the call's subsequent `tool_result` blocks is rejected with the `unexpected tool_use_id` error.